Months ago, a board-game publisher enabled prompt and response storage on Amazon Bedrock in one AWS region so that its rules-lookup bot could use Claude Fable. Now another developer in the same AWS account is building a playtest-feedback summarizer on Claude Opus 5.6. He never touched that switch and supposes that it covers only the bot.

The Bedrock data retention setting isn't tied to the model that prompted it. It applies across the AWS account in each region where it has been set. Since retention is already on, and neither Anthropic nor AWS has confirmed this account for zero data retention with Claude Opus 5.6, the summarizer's prompts and responses are retained too.

To know what applies to his workload, he checks the account's setting in each region that he uses. He also checks the project, because a project can have its own setting.